Cache reads, reported as `cache_read_input_tokens` on the Claude API, can land only at positions where an earlier request wrote a breakpoint. This limits what the `usage` fields reveal. When a cached prefix breaks, reads just collapse, often to zero, which proves that something changed without indicating the location. Pinpointing the exact spot takes a diff of request payloads or cache diagnostics, the opt-in server-side comparison on platforms that offer it.